Sixty-five is the number of technique schemas that the instrument-data-to-allotrope skill, part of Anthropic's bio-research plugin, reports for the Allotrope Simple Model (ASM), a JSON-based standard for laboratory instrument data. The techniques it names include x-ray-powder-diffraction, spectrophotometry, raman, plate-reader, pcr, nmr, mass-spectrometry, liquid-chromatography, lc-ms, gc-ms, flow-cytometry, cell-counting and absorbance. All are kept at https://gitlab.com/allotrope-public/asm/-/tree/main/json-schemas/adm, in the official ASM repository.